The effort setting comes first when tuning adaptive thinking on Claude Platform, ahead of any guidance written into the prompt, because it is the main control. Every level affects two things: how often Claude thinks and how deep that thinking goes. A thinking block is not guaranteed at any level, so a response can still arrive without one.